An architecture firm's budget widget shows two numbers: total Claude spending and spending on conversations and Cowork. The first is steady, yet the second keeps shrinking.

Staff are moving to Chat and Cowork unified, which brings Cowork's features into claude.ai chat. In the Claude Enterprise Analytics API, a user's usage leaves the chat and Cowork figures for the unified figures once they start using it, while earlier days stay under chat or Cowork. Organization-wide total token usage, total cost, and overall active user counts do not change. A cost or usage report filtered by product omits the unified usage unless `products[]` includes it:

```
products[]=chat&products[]=cowork&products[]=chat_cowork_unified
```

The cost and usage report endpoints apply to usage-based Enterprise plans (usage credits only on seat-based plans). They are legacy but supported; new integrations should use the Usage and Cost Analytics API.